Fetching, changing and removing a single credential of a Claude Tag bundle all use the path `/v1/organizations/claude_tag/bundles/{bundle_id}/credentials/{credential_id}`, and only the HTTP verb varies: GET, POST or DELETE. A fetch or change yields `*anthropic.BetaClaudeTagBundleCredential`, whereas a removal yields `*anthropic.BetaClaudeTagDeletedBundleCredential`. The Anthropic Go SDK exposes the three operations in beta as `Credentials.Get`, `Credentials.Update` and `Credentials.Delete`, each called with a `credentialID` string and its own params struct.

```go
cred, err := client.Beta.Organization.ClaudeTag.Bundles.Credentials.Get(ctx, credentialID, getParams)
cred, err = client.Beta.Organization.ClaudeTag.Bundles.Credentials.Update(ctx, credentialID, updateParams)
gone, err := client.Beta.Organization.ClaudeTag.Bundles.Credentials.Delete(ctx, credentialID, deleteParams)
```